**I want to propose some automation to the MCP Infrastructure WG. Any design principles I should follow, or can I start a fresh tool from scratch?**

Look at what exists first, because the charter of the Model Context Protocol (MCP) Infrastructure Working Group says the group should build on existing repositories and tools. Two more principles shape a proposal. Shared workflows should cover a resource's whole life, making it easy to create, manage and remove, so think about cleanup as well as setup. Configuration and changes should also be recorded, so that others can review them and reproduce them later. A script that creates resources without recording their configuration would miss that last expectation.